**If I never set thinking `display`, do I get Claude's between-tool notes?**

You get the blocks but not the words. On models that write progress updates (beta) as `thinking` blocks, `display` defaults to `"omitted"`, and that value leaves update blocks empty. Those models are Claude Fable 5.2, Fable 5.1, Fable 5, Mythos 5.2, Mythos 5.1, Opus 5.6, Opus 5.5, Sonnet 5.6 and Sonnet 5.5.

Getting text from the Claude API takes a different setting:

- `display: "updates"` with the `thinking-display-updates-2026-08-18` beta returns text only for updates.
- `display: "summarized"` gives updates text, with nothing to tell them from reasoning.
- `display: "titles"` gives an update block at most one thinking title.
- `type: "between_tools"` on Claude Sonnet 5.5 returns update text with no beta.